**Q: If TRES returns no supported exchanges at all, I gather the upload skill just tells the user and points to the help site. True?**

True. The tres-wallets-upload skill in the TRES Finance plugin for Claude Code fetches the live list of validated exchanges from TRES MCP and says never to hardcode it:

```graphql
query GetAllValidatedExchanges {
  ledgerFilters {
    allValidatedExchanges {
      id
      displayName
    }
  }
}
```

Normally that list is sorted A-Z by `displayName` and presented for the user to choose from. When `allValidatedExchanges` comes back empty, the skill's fallback is for Claude to inform the user and link to https://help.tres.finance.